A yacht-charter firm lets its booking agents ask Claude about boat availability stored on an in-house server. The developer replaced the connection's token two weeks ago, yet today every request fails, and she assumes credentials can't be the cause.

They still can be. Her connection is a Claude Enterprise MCP tunnel, and its tunnel stack (the components she deployed to run it) depends on three credentials that expire: a connect token, a server certificate and a certificate authority (CA). Requests through the tunnel fail when any one of them expires, so a fresh token rules out only one suspect. The server certificate and the CA are next on her list.

Once service is back, she should set three separate reminders, one per credential. The connect token's date is on the tunnel's page in claude.ai. Where the other two dates are found depends on the tunnel's certificate option.